Lens-condition notes at a camera-rental shop sometimes lack an update that the intake agent clearly made. The developer has combed through the agent's messages and tool results for an error and found nothing but successes.

The search is in the wrong place. The shop uses a memory store with `access: "read_write"` in a self-hosted sandbox of Claude Managed Agents (beta). If a memory changed in the store while the agent edited or deleted its local file, the worker's next sync keeps the store's version, and the agent's edit or deletion is lost. The tool call has already succeeded by then, and nothing tells the agent.

The only sign is a warning in the log of the worker, the process you run that downloads and syncs the store. To catch these losses, watch that log for warnings.